A Security Administrator, Compliance Administrator, Compliance Data Administrator, or Azure Information Protection Administrator can sign in to link a Microsoft Entra tenant to Claude, but can't grant the admin approval that Microsoft may request on the first attempt. That person needs a Global Administrator or Privileged Role Administrator to approve, then repeats the connection. Those two roles can both sign in and approve during the connection. Under Privileged Identity Management, the role must be activated ahead of sign-in. These requirements apply to sensitivity label blocking, in beta for Enterprise plans.